"Can we stop labeling this connector experimental?" asks the product owner at a fintech company. Her engineering-metrics team built an internal tool that pulls in records of what staff did with Anthropic's coding and desktop agents, and the roadmap has kept it in a trial state while the underlying endpoints were still in beta.

For two products, the beta ended. On August 26, 2026, the Compliance API session endpoints, which retrieve session transcripts, came out of beta for Cowork sessions and Claude Code sessions. A tool that reads transcripts of those two kinds of session no longer depends on beta endpoints.

The same date carried a separate, narrower change. Transcripts of Claude Science sessions and Claude for Microsoft 365 sessions were added to the local session endpoints in beta for Claude Enterprise organizations, so the experimental label still suited those products.